`CMA_operate_in_production.ipynb` is the production-setup tutorial among the Claude Managed Agents cookbooks in anthropics/claude-cookbooks. It covers MCP toolsets, vaults for per-end-user credentials, `inference_geo` pinning for residency, and the resource lifecycle CRUD verbs. Two webhook patterns are shown as well, `session.status_idled` and `session.budget_reached`, which support human-in-the-loop (HITL) work and cost supervision without long-lived connections. The notebook's vault-backed MCP example needs `GITHUB_TOKEN` set.